The team behind a brewery batch-planning assistant on Claude Sonnet 5.5 must choose between two outcomes when its code alters earlier turns: the brewer sees a failed request, or the chat continues with some reasoning gone. One known history rewrite is still on the backlog.

That choice is `prefix_mismatch_behavior`, part of preserved thinking on the Claude API, which checks replayed `thinking` blocks against the conversation that produced them. It has two production values. `"error"` fails the request loudly and suits integrations where a mismatch can only mean a bug. `"drop_block"` degrades: the reasoning after the edit point is lost, but service continues, and it is meant as a stopgap. Because the brewery team has measured a cause and not yet fixed it, `"error"` is ruled out in production for now, so it sets `"drop_block"` explicitly under the header.